After a reorganization, a bicycle manufacturer's owner retired the whole "division" label in claude.ai, along with one plant name under a separate "plant" label. A developer's script now can't assign divisions to Claude projects or put the old plant name on a new one, and he wants to know what is still possible.

These are the archiving rules for project tags in the Claude Admin API (beta, header `ce-project-tags-2026-10-09`). A tag key is the label's name, and a value is what a project carries under it.

For an archived tag key such as division, the API can remove the value from a project. It can't give a project a new value for that key, and it can't add values to the key's list.

An archived value such as the old plant name can't be set on a project that doesn't already have it. His script should clear divisions where wanted and choose another plant value for new projects.